Prefetching, returning more per call, moving steps into code and programmatic tool calling are the agent-loop efficiency levers for a Claude API agent that makes many model calls in one loop. Prefetching means fetching up front what the application already knows the task needs. Two of the four carry a stated trade-off. A prefetch can delay the first visible output, which matters when someone is watching the response. Returning bigger pages of results adds input tokens.